To stop Claude from signing in and acting as you on a website while you're away, delete the scheduled task, remove the stored login, or change it to "Ask every time." Claude gains that ability after you approve an "Always allow" saved login for a scheduled task running in the cloud browser. Approval happens the first time the task needs the login, in Claude for iOS, Claude for Mac, or on the web, and subsequent runs usually proceed without asking. Saved logins are a beta for Pro, Max, and Ultra plans in the US, arriving gradually.